**Enabling advisor consultations in a Messages API request**

Adding a tool of type `advisor_20260301` to the `tools` of a Messages API request is only part of the setup for letting a faster executor model seek guidance from a stronger advisor model. Because the advisor tool on Claude Platform is in beta, the request also needs a beta header, and its exact value is:

```
advisor-tool-2026-03-01
```